**I was under the impression that every self-hosted Claude Managed Agents setting works either way, YAML or environment variable, take your pick. True?**

Not for all of them. Two labels in the configuration reference mark the exceptions.

* **File only:** The setting has no environment variable. The YAML settings file (`compose.config.yaml` on Docker Compose, `server.config` on Kubernetes) is where you set it.
* **Environment only:** The setting must stay out of the settings file. If you put it there, the server doesn't start.

The second label deserves extra care when you consolidate configuration. Moving an "Environment only" value into the YAML to keep things tidy stops the server at its next start. Check a setting's label before you move it in either direction.